**`Remote Control stopped` messages in Claude Code**

Two Claude Code messages beginning `Remote Control stopped —` point to the account state of the app that runs the session. `Remote Control stopped — the app running this session is signed out of Claude` means that app has signed out. `Remote Control stopped — the app running this session is now signed in to a different Claude account` means it has switched accounts. Remote Control ends in either case, and Claude Code treats both messages as authentication errors.